**Q: For my MCP elicitation form I want a yes/no field, a pick-one list, and only one mandatory field. How do I describe that?**

Describe it in `requestedSchema`. In the Model Context Protocol (MCP), a form-mode `elicitation/create` request carries this object schema, and the client uses it to build the form and validate the response. Properties can include booleans, optionally with a `default`, and strings with an `enum` of choices. Each property can have a `description`, and the `required` array lists the mandatory fields.

```json
"requestedSchema": {
  "type": "object",
  "properties": {
    "confirmBooking": { "type": "boolean" },
    "seatPreference": {
      "type": "string",
      "enum": ["window", "aisle", "no preference"],
      "description": "Preferred seat type for flights"
    },
    "travelInsurance": {
      "type": "boolean",
      "default": false,
      "description": "Add travel insurance ($150)"
    }
  },
  "required": ["confirmBooking"]
}
```

Only `confirmBooking` is mandatory here.